**`builtinBrowserDataImportEnabled` in Claude Desktop on third-party (3P)**

`builtinBrowserDataImportEnabled` lets users copy cookies from Chrome, Edge, Brave, or Firefox into the built-in browser, so websites open already signed in. Claude can then use those websites as the signed-in user. The key requires Claude Desktop on third-party (3P) version 20.12914.0 or later and goes beside `builtinBrowserEnabled`:

```json
{
  "builtinBrowserEnabled": true,
  "builtinBrowserDataImportEnabled": true
}
```

It stays off until an admin sets it, and organizations managed from the Enterprise Admin Console can't use it. On Windows, only Firefox's cookies can be imported.